**How to set up the Skills cookbook from anthropics/claude-cookbooks**

These steps prepare a machine for the Skills cookbook, the Jupyter notebook project in the `skills/` directory of anthropics/claude-cookbooks. The project shows developers how to integrate Claude's Skills, packaged instructions, code and resources for specific tasks, into their applications, using Excel, PowerPoint and PDF generation as its subject.

1. Create a virtual environment and activate it. On Windows the activation command is `venv\Scripts\activate`.

```bash
python -m venv venv
source venv/bin/activate
```

2. Install the dependencies, then copy the example environment file and add your `ANTHROPIC_API_KEY` to `.env`.

```bash
pip install -r requirements.txt
cp .env.example .env
```

3. Check which Anthropic Python SDK is installed. The cookbook needs version 2.0.0 or later.

```bash
python -c "import anthropic; print(f'SDK Version: {anthropic.__version__}')"
```

4. If the version is older, upgrade it, and restart the Jupyter kernel after the upgrade.

```bash
pip install "anthropic>=2.0.0"
```

5. Open the notebooks with `jupyter notebook`. VSCode with the Jupyter extension also works, provided the venv kernel is selected through Cmd+Shift+P and "Python: Select Interpreter".

The cookbook's CLAUDE.md describes what the 2.x SDK provides. The Skills and Files APIs are generally available (GA) there as `client.skills` and `client.files`. Skill objects expose `display_name` and `latest_version_id`, and each skill version is addressed by its `id`.